**`outcome_evaluations` in a Managed Agents session**

`outcome_evaluations` is an array in the session returned by the Claude API's beta Get Session endpoint. Its entries have `type: "outcome_evaluation"` and carry `outcome_id`, `description`, `result`, `explanation`, `iteration` and `completed_at`. The example entry has an ID starting with `outc_` and a result of `"satisfied"`.

```json
{
  "completed_at": "2026-03-15T10:02:31Z",
  "description": "Produce a 2-page summary as summary.md",
  "explanation": "All five sections present with inline citations.",
  "iteration": 0,
  "outcome_id": "outc_011CZkZRSw2kEfs6ncTVmjxP",
  "result": "satisfied",
  "type": "outcome_evaluation"
}
```